Support lead Hana wants her team to ask Claude in their Slack channel whether a customer's bug is already being worked on. Engineering agrees, provided Claude leaves the code and the discussion threads untouched. In Claude Tag, the **Read-only** level for a GitHub repository is meant for code Claude should read but not change.

With **Read-only** in effect in a channel, the Claude GitHub App, which is Claude's own GitHub identity, can clone the repository and read its issues and pull requests. It can't push, open pull requests, or comment.

Two exceptions matter to Hana. The level doesn't apply in one-to-one DMs from members who have connected a Claude account, because those run on the member's own account. It also holds only where no other grant gives Claude write access to the repository in that channel.